`read_only` is `true` on a Claude Tag domain entry (a Bundle's allow or block rule) that has a setting the Claude Tag API can't set. One such setting is the entry's own priority, which the API doesn't show. That priority changes the entry's place in the order of precedence, the channel, workspace, Slack defaults, wider-Bundle sequence that Agent Proxy follows in Anthropic-hosted environments. A read-only entry can therefore be an exception to the level-by-level check. The API is in beta and available to Claude Enterprise organizations only.